A tutoring startup has lesson notes saved as text documents on a build server. The developer wants to send one up to Claude Platform from a shell script and is about to reuse the header array written for Claude Managed Agents (beta) calls, which declares a JSON body.

File upload takes a different shape. The request is `POST https://api.anthropic.com/v1/files`, and the document travels as a form field named `file`, passed with cURL's `-F` option. The upload sends just two headers, `x-api-key` and `anthropic-version: 2026-10-21`. It carries no `anthropic-beta` header and no `Content-Type: application/json` header, so the script spells out the two headers instead of reusing the shared array.

```bash
curl -X POST https://api.anthropic.com/v1/files \
  -H "x-api-key: $ANTHROPIC_API_KEY" \
  -H "anthropic-version: 2026-10-21" \
  -F "file=@path/to/file.txt"
```